**PyMuPDF for highlighting Claude's PDF citations**

PyMuPDF is the third-party Python library that the Claude Cookbook citations notebook pairs with Claude to highlight PDF citations. The package installs as `pymupdf` but is imported under the name `fitz`. Because PDF citations from the Claude API locate passages by page number only, the notebook searches the cited pages for the quoted text, highlights the matches, and writes a new annotated PDF.

```python
%pip install anthropic pymupdf --quiet
```

```python
import fitz  # PyMuPDF
```